# Postmortem: a coding agent's first week on Claude Opus 5.6

**Background.** In this illustrative incident, a team moved an agentic coding service from Claude Opus 4.8 to Claude Opus 5.6 on the Messages API, running at `xhigh` effort. Three problems surfaced.

**Problem 1: 400 errors mid-loop.** After running a tool, the loop appended a short text reminder next to each `tool_result` block. When a Claude Opus 5.6 response calls server tools and client tools together, the reply must contain only `tool_result` blocks, and anything else returns a 400 error. Claude Opus 5.6 issues these combined calls more often than Claude Opus 5.5. *Fix:* replies to such responses now carry `tool_result` blocks and nothing more.

**Problem 2: long turns cut off.** The old `max_tokens` value was low, and thinking counts toward that limit. *Fix:* the team raised it to 128,000, the starting point for agentic coding, and began streaming the response, as recommended at such limits. A separate non-coding job at `max` effort got the 64,000 starting value, also streamed. The setting is `maxTokens` in Java and PHP and `MaxTokens` in C# and Go.

**Problem 3: misleading schedules.** Managers asked the agent how long a refactor would take and planned staff time around the answer. Claude Opus 5.6 usually estimates time as if it will do the work itself. *Fix:* planning prompts now say when people will carry out the task.

**Follow-up.** The team is trialing a task budget, a beta feature that tells the model how many tokens it has for an entire agentic loop. It requires the `task-budgets-2026-03-13` beta header and is recommended for code arriving from Claude Opus 4.8, 4.7, 4.6, 4.5, or 4.1.